# Bug report: per-model beta lookup breaks fallback credit

**Component:** request builder for the Claude API and Claude Models on Google Cloud (Google managed)

**Observed.** After a refusal, retries that carry a fallback credit token (beta; it avoids paying twice to cache the conversation on another model) come back with `body_mismatch` in `usage.fallback_credit`, although `system`, `messages` and `tools` are identical.

**Cause.** The builder picks betas from a table keyed by model name, so the retry's list differs from the refused request's. `body_mismatch` covers a changed field, message or beta. Both requests must send the same betas, and a different model is no ground for adding or dropping one.

**Fix.** Copy the refused request's betas, then apply only these rules.

| Beta | Treatment |
| --- | --- |
| `fallback-credit` and `server-side-fallback` betas | May differ, but the retry needs one |
| `fast-mode-2026-02-01` | Exempt on the Claude API; must be absent from the retry on Google Cloud (Google managed) |
| `thinking-binding-controls-2026-08-01` | Exempt, apart from Google Cloud (Google managed) and Amazon Bedrock |
| `context-1m-2025-08-07` | Does nothing on models with a 1M-token context window; send it on neither request |

**Recovery for live traffic.** A `body_mismatch` can be repaired within 5 minutes of the refusal by restoring what changed. If the difference is an assistant message that the retry added, leave that message out.

**Related, not a duplicate.** Some retries report `variant_fields_present`. There the fallback model rejects certain settings, and the response names them in `remove_to_redeem`. Deleting those fields within the same 5 minutes redeems the token, so this reason needs its own handler: it asks for removal, where `body_mismatch` usually asks for restoration.